`Retry-After` gives the number of seconds to wait when the Admin API's External Storage attach request returns a 503 error with `error.details.error_code` set to `authorization_check_unavailable`. Anthropic's approval for customer-owned storage (Enterprise Frontier Safeguards, beta) couldn't be checked at that moment, and nothing changed, so send the same request after the wait. Registering or activating a bucket can return this code and `grant_required` as well. No workspace is involved in those steps, so their message refers to your organization's approval.